The Anthropic SDK for Go consists mostly of generated code, meaning code produced by a generator program. Its CONTRIBUTING.md says that modifications "will be persisted between generations", so a hand edit survives when the code is generated again. The guide attaches a warning to this: such modifications may result in merge conflicts between manual patches and changes from the generator.